The Pendo connector is listed in the Claude marketplace at claude.com/marketplace/plugins/pendo. Its listing sums up the job in one line: "Connect to Pendo for product and user insights." The connector links Claude to Pendo and brings two kinds of information into AI environments, namely product analytics and behavioral data. The marketplace page carries an "Add to Claude" link, which opens in a new tab.